Kenji's Claude Code plugin for game-asset pipelines works only on recent releases, and so far he has said so in a bold line of his README.

The `engines` field in the manifest, `.claude-plugin/plugin.json`, states it in the plugin itself. It is an object that declares the Claude Code versions the plugin works on, written as a semver range under the `claude-code` key:

```json
{
  "name": "asset-pipeline",
  "engines": { "claude-code": ">=2.1.400" }
}
```

The field requires Claude Code v2.1.323 or later. It also has a cost on old installs: v2.0.15 through v2.1.75 reject any manifest containing `engines` with an `Unrecognized key` error. Kenji has a second, simpler plugin that a contractor runs on v2.1.60, so he omits `engines` from that one to keep it working.